**`us.` and `au.`: each prefix has its own set of AWS regions**

`us.` and `au.` are regional prefixes for Claude model IDs on Amazon Bedrock's `bedrock-runtime` endpoint. They select regional endpoints, labeled CRIS, which route traffic through a named geography (`au` stands for Australia). Each prefix covers certain AWS regions, and the request has to be sent to one of them. A `us.` model ID such as `us.anthropic.claude-opus-4-6-v1` goes to a region such as `us-west-2`, while an `au.` model ID goes to a region such as `ap-southeast-2`.